**Reading through the Claude Tag channels data source in the Anthropic Terraform provider, the grid channel level looks like it returns Slack's native IDs instead of the `slch_` kind. Have I read that correctly?**

You have. In `anthropic_beta_claude_tag_slack_channels`, the `slack_grid_channel` level under `items.sources.model` and `items.sources.reply_mode` contains a read-only object called `slack`, which holds Slack's own identifiers for the channel under that other workspace. It has two strings. `channel_id` is Slack's identifier for the channel and starts with `C` or `G`, such as `C0456EFGH`. `workspace_id` is Slack's identifier for the workspace the channel is in and starts with `T`, such as `T0123ABCD`. The paths for the model setting are:

```
items.sources.model.slack_grid_channel.slack.channel_id
items.sources.model.slack_grid_channel.slack.workspace_id
```